**Starting a prototype before anyone approves anything**

Mei Lin, a doctoral student in earth sciences, wants to call Claude from her analysis scripts. She assumes that academics need Anthropic's permission first, so her prototype has sat untouched for two weeks while she works out whom to ask.

She can begin today. Creating a Claude Console account gives immediate access to the Claude model family via API, with no need to contact Anthropic beforehand. Anthropic's AI for Science Program, which awards free API credits to researchers in academia and nonprofit organizations, is a way to cover costs and is not a gate to the API. Mei can create the Claude Console account, purchase API credits, and build her prototype now. If her lab also wants free credits, it can complete the AI for Science application form separately, and API access does not depend on the outcome.